# Questions and answers: sign-in and pacing in multi-session MCP Inspector load runs

*My MCP server sits behind a gateway. Which Inspector flag resembles its traffic?*

Use `--load-churn`. Such a server mostly sees many short-lived sessions. Under churn, every worker loops through connecting, making `--load-churn-calls` calls and disconnecting, which puts session setup and per-session state under load. The call count per session defaults to `1`. By contrast, `--load-connections` opens its sessions a single time and holds them.

*Can I use both flags together, or use churn over stdio?*

Neither is possible. `--load-churn` is not combined with `--load-connections`, and it supports HTTP and SSE only.

*Will each new session ask me to sign in?*

It will not. Churned sessions rely on stored credentials only, so any sign-in is completed by the CLI's first connection. With `--load-connections`, the extra connections borrow the first connection's OAuth token and never begin a sign-in themselves.

*Why do call errors appear in a `--load-connections` run once the token expires?*

Check whether the server rotates refresh tokens. Two connections that try to refresh an expired token simultaneously can lose a refresh, and that loss surfaces as call errors.

*I set `--load-rate` with `--load-churn`, and the calls are unevenly spaced. Why?*

In churn mode the rate governs a session's turn, and the turn includes connecting. A slow handshake therefore pushes calls away from the even grid of scheduled slots.

*What does `droppedSlots` tell me in that run?*

It includes the slots that were lost because a connect failed or finished late.